The current assets block of the balance sheet template in the initiating-coverage skill holds five lines: Cash & Equivalents, Accounts Receivable, Inventory, Prepaid expenses and Other current assets. A sixth row, Total Current Assets, sums them. It is the first block under the ASSETS heading. The skill is part of the equity-research plugin in Anthropic's anthropics/financial-services GitHub repository, and the template appears in Step 6 of Task 2, Financial Modeling, where Claude builds the balance sheet for an Excel model.